**I'm new to this and short on time. My understanding is that the `k12-check-for-understanding` skill won't pepper me with setup questions. Is that true?**

Yes. Step 1 (Clarify) of the `k12-check-for-understanding` skill allows at most one question, and only when the answer changes the items. There are two cases: the grade, when it isn't stated or inferable, or which standard, when the topic maps to two plausible ones. Everything else defaults silently, and the skill tells Claude never to ask about item count, format or rigor. This limit applies to Step 1; later, in Step 3, the skill does stop to confirm the focus of the check with the teacher.